**Q: I've opened `local-agent-mode-sessions` looking for my old Dispatch data. Which subfolders hold the memory and the chat logs?**

Go three levels down. For Dispatch, the retired Claude Cowork beta feature, open the folder named with your account ID inside `local-agent-mode-sessions`, then the folder named with your organization ID, and then `agent`. There, your memory notes are in `memory`. The chat logs are raw files in folders whose names begin with `local_ditto_`. Copy these files to another location; don't move or delete the originals. One item you probably won't find is your list of scheduled tasks, which usually isn't stored in this folder.